To diagnose broken storefronts, a web-agency tool has Claude load client pages and collect console messages and network activity. The developer reasons that these come from the browser's internals, so he passes them along as reliable, while handling only the visible text with suspicion.

That distinction doesn't hold in the beta browser toolset of Claude's Python and TypeScript SDKs. Everything a page returns is to be treated as untrusted. The list includes page text, screenshots, console entries, network entries, tab titles, and download names.

The tool should handle its console and network data with the same caution as the body text. The same thinking applies to approval prompts: when a `confirm` callable shows a person the page's URL and the call's input, it should first escape every character outside printable ASCII, because both can carry text from the page.